When a developer opens a session to fix a reported finding, the Claude Enterprise organization's AI security server gets to allow or deny the requests in that session through Inference hooks. The hosted scan of the connected repository is different, because its model calls aren't governed and never reach the endpoint. This split applies to Claude Security, whose scans are in beta and whose plugin in Claude Code is governed.